**What fields does a Safety Case file contain?**

*Writing a parser for Enterprise Frontier Safeguards cases. What's the top-level shape, and what do I key on?*

In this beta, Anthropic writes each case to `review-cases/<id>.json` in your Case bucket (path shown for Amazon S3). The top-level fields are `schema_version`, `id`, `status`, `created_at`, `updated_at`, `workspace_id`, `policy_categories`, `enforcement_action`, `transcripts` and `derived_data_object_keys`.

Key on `id`, for example `rvc_01Hq3Zt8KpWv5NcR2yLbXs7D`. It starts with `rvc_`, names this file and your response file, and matches the Safety Cases API's ID.

Both timestamps are UTC. `workspace_id` begins with `wrkspc_`, or is `null` when the messages name no workspace. `derived_data_object_keys` lists extra files that Anthropic adds and can be empty. Anthropic's sample file has `schema_version` 1, and later versions can add fields, so tolerate unfamiliar ones.